**`actionURLs` in AWS SDK package 0.9.0 (TypeScript)**

`actionURLs` on `userProfiles` or `beta.userProfiles` is not served by the AWS gateway. Version 0.9.0 of the AWS SDK package in Anthropic's TypeScript SDK repository, released on 2026-10-20, began throwing an `AnthropicError` when it is read. The change covered both of these paths:

```ts
userProfiles.actionURLs       // throws AnthropicError when read
beta.userProfiles.actionURLs  // throws AnthropicError when read
```

Reading the property is enough to trigger the error.